**Is connecting a bucket to EFS a one-way door? I'm nervous about granting access we can't take back.**

You can take it back. With customer-owned storage in Enterprise Frontier Safeguards (EFS, in beta), removing Anthropic's access is within your control on both Amazon S3 and Google Cloud Storage. Use the "Stop using your bucket" procedure for your bucket type and carry out its steps in the order given. Consider the effect on traffic first. EFS requires your bucket for Sealed Safety Data (prompts, responses, and model reasoning encrypted in Anthropic's format), so once access is gone, requests in the affected workspace may be refused until it's restored.